At a forty-person nonprofit, the office manager also handles HR, and the one developer on staff is booked for months. She would like to ask Claude questions about the organization's staff data, but she assumes that wiring the two systems together means a ticket, a wait and someone writing code.

The Shapes listing in the Claude Marketplace addresses that worry in one sentence: "Connect in minutes, no engineering required." The connection in question is Shapes MCP, which links Claude directly to live HR data. Both the short setup time and the absence of engineering work are the listing's own claims. If her organization keeps its people data in Shapes, the listing indicates she does not need the developer for this step. The listing provides an "Add to Claude" button, which opens in a new tab.